Attendees in Anthropic's agent-sdk-workshop improve an agent by steps like adjusting its prompt or adding a sub-agent, so the agent they receive needs room left for improvement. It still has to run on the first try and give plausible output. An author building a breakout, one of the repository's agent scenarios, aims for both properties, working and deliberately imperfect, when writing the starting config in `config.py`.